# Annotated Configuration: Claude Model IDs for Two AWS Routes

This JSON lookup table, kept in an application's own settings, maps the four latest Claude models to their IDs on each AWS route.

```json
{
  "claude_platform_on_aws": {
    "fable": "claude-fable-5-2",
    "opus": "claude-opus-5-6",
    "sonnet": "claude-sonnet-5-6",
    "haiku": "claude-haiku-5-5"
  },
  "amazon_bedrock": {
    "fable": "global.anthropic.claude-fable-5-2",
    "opus": "global.anthropic.claude-opus-5-6",
    "sonnet": "global.anthropic.claude-sonnet-5-6",
    "haiku": "anthropic.claude-haiku-5-5"
  }
}
```

**The first block can be reused.** Those strings are the Claude API IDs. For these four models they are identical on Microsoft Foundry and on both Claude Models on Google Cloud offerings, Google managed and Anthropic managed. Where the Claude API has an alias for a model, Claude Platform on AWS takes the dateless form.

**The second block is written out in full** because the prefixes are not uniform: Claude Haiku 5.5 begins with `anthropic.` and the other three with `global.anthropic.`. Amazon Bedrock has two endpoints, bedrock-mantle and bedrock-runtime. The listed Bedrock ID is the bedrock-mantle one, unless Bedrock serves the model only on bedrock-runtime, in which case it is the inference profile ID. For Claude Sonnet 4.5 and later, Bedrock also offers global endpoints with dynamic routing and regional endpoints with guaranteed data routing.

**No dated variant is missing.** From the 4.6 generation on, a dateless ID such as `claude-sonnet-5-6` is a pinned snapshot in its own right, and the Claude API alias repeats it. Only for models before the 4.6 generation is the alias a convenience pointer to a dated ID.

**The two blocks age on different schedules.** Claude Platform on AWS follows Anthropic's first-party model lifecycle, whereas Amazon Bedrock sets lifecycle dates of its own.